**Serializer faults in Claude assistant turns**

A serializer is the code that converts Claude's responses into a stored form and back. In conversations on Claude models with preserved thinking, four of its habits are harmful: dropping block types it doesn't know, reordering blocks, merging blocks, and splitting blocks. Any one of them changes what came before every later block. The thinking after such a change can become invalid, and the Claude API request then fails the prefix check and can return a 400 error. Send back each response's whole `content` array in its original order.